Does your authorization server's metadata list `offline_access`? If so, add that scope to the set Claude requests at sign-in, because it lets members of a Claude Enterprise organization stay connected to an MCP server reached through an MCP tunnel. Put a space between scopes, for example `openid docs:read docs:write offline_access`. The string goes in **Requested scopes**, one of the fields an Owner fills in after turning on **Tunnel OAuth configuration** for the connector.